While reviewing a pull request for a gardening-advice chatbot, a senior engineer spots a comment above the code that asks Claude for replies. It reads: "Eligible for zero retention on every model, no exceptions." She wants the comment to be accurate before it gets copied into other files.

The chatbot uses the Claude Messages API, and the comment is only partly right. The Messages API is eligible for zero data retention (ZDR), and that eligibility covers standard API calls for generating Claude responses, made to `/v1/messages`. However, restrictions apply to the models that Anthropic designates as Covered Models. The API being available for all models is a separate matter from ZDR eligibility being unrestricted.

She suggests this replacement: "Messages API: ZDR eligible for standard API calls that generate Claude responses. Restrictions apply to Covered Models."